**Questions about starting a Claude cost search from the cheap end**

When an eval is used to cut the cost of a Claude app, each pairing of a model tier with an effort level is called a cell. Starting from the bottom means testing cheap cells first and escalating only when quality fails.

*When is that a reasonable way to begin?*
In two situations. The first is steady-state tuning: the app already runs on a current-generation model with a tuned prompt and only needs trimming. Sweep effort downward from today's setting, and always include one probe of the next tier up at low effort. The second is a total budget of only a cell or two, combined with a round-0 diagnostic that reads "exception class". Then go straight to the same-tier successor model at low effort.

*Why pay for a probe of a higher tier when the goal is savings?*
A bottom-up sweep escalates on a quality failure. If a lower tier shows acceptable quality at a high cost, nothing triggers escalation, and a cheaper, better cell one tier up at low effort is never tested.

*Can a higher tier really cost less?*
Measured cost bands of adjacent tiers overlap. In one program, the top tier's low-effort cell came in at about 0.8× the mid tier's medium-effort cell on one draw and about 1.5× on another, and it solved more cases both times. The mid cell was itself a single draw. This shows the hazard exists, but the blind spot did not fire there: the mid cell also failed the quality floor, so a bottom-up sweep would have escalated anyway.

*What does the small-budget shortcut give up?*
It accepts the risk of missing the inversion, the case where a higher tier turns out to be the cheaper one.